**I'm sketching a type for what comes back when I retrieve a Claude dream. What fields should I expect?**

`GET /v1/dreams/{dream_id}` returns a `BetaDream` object, which represents a dream: an asynchronous job that rewrites a memory store in reorganized form. The example 200 response shows these fields:

- Identity and state: `id`, `type` (`"dream"`), `status` (for example `"pending"`) and `session_id`
- Timestamps: `created_at`, `ended_at` and `archived_at`
- `error`, an object with `message` and `type`
- `inputs`, `outputs`, `instructions` and `output_behavior`
- `model`, an object with `id` and `speed` (shown as `"standard"`)
- `usage`, the token counts

Keep your type easy to revise. The Dreams API is in research preview, and response shapes may change without the deprecation period that stable endpoints have.